**Q: Brand new to Claude Code and I don't want to think about models all day. Which one should I just leave on?**

Pick Sonnet. It is the recommended default model in Claude Code and the right choice for most tasks: everyday feature work, bug fixes, tests, documentation, and code review. To select it, type `/model` in your session and choose Sonnet if you haven't already.

The choice isn't permanent, because Claude Code lets you switch models mid-session with the same command. Move up to Opus when you face a large-scale refactor, complex debugging, an architecture decision, or a high-stakes change. Drop to Haiku for quick questions, formatting, and mechanical edits.